A concert-venue software team already uses an Azure service principal for its build pipeline and would like the seating-plan agents to sign in the same way. Those agents run on a self-hosted Claude Managed Agents server that calls Microsoft Foundry.

Microsoft Entra ID covers this. With `ANTHROPIC_FOUNDRY_API_KEY` left unset, the server gets a token for one of three identity kinds: a service principal, a workload identity on Azure Kubernetes Service, or a managed identity. For a service principal, the server's environment needs `AZURE_TENANT_ID`, `AZURE_CLIENT_ID`, and `AZURE_CLIENT_SECRET`.

Whichever kind the team chooses, the identity needs an Azure role on the Foundry resource that allows calls to its model deployments, so the pipeline's existing principal may need that role added.